An incident-response startup wants Claude Mythos 5.2 behind its log-analysis tool. The developer already calls `claude-fable-5-2` on the Claude API and hunts for a switch that unlocks the other model.

Access depends on verification of the organization. Claude Mythos 5.2 is available only to organizations verified through one of Anthropic's verification programs, such as the Cyber Verification Program. There are two ways to request access: apply to the program that covers the use case, or contact the account team.

Once it has access, the startup uses the ID `claude-mythos-5-2` on the Claude API. Development doesn't have to wait, because Claude Mythos 5.2 has the same capabilities as Claude Fable 5.2, and Claude Fable 5.2 is available to all customers on the Claude API.